Quick is one of the three review levels in Claude's Code Review, alongside Standard and Deep. A review level is the setting that controls how thorough Code Review is. Anthropic's changelog describes Quick as a lighter pass, and of the three levels it is the fastest and costs the least. It is not the default level, which is Standard.